# Runbook: the recurring review of a Managed Agents host list

**Scope:** Claude Managed Agents (beta) cloud environments, which define the sandbox an agent runs in. The guiding rule is least privilege: grant the minimum network access the agent requires, and audit the allowed hosts regularly.

**1. Check the mode.** `limited` is the mode to use unless the agent must reach sites you cannot list in advance. For any environment on `unrestricted`, confirm that this reason still applies and that someone has reviewed the risks. That mode gives the sandbox full outbound access, held back only by a general safety blocklist.

**2. Justify each host.** A well-scoped environment names its hosts explicitly, as in this Python SDK call:

```python
environment = client.beta.environments.create(
    name="orders-api-only",
    config={
        "type": "cloud",
        "networking": {
            "type": "limited",
            "allowed_hosts": ["api.example.com"],
        },
    },
)
```

Entries that the agent's task no longer needs do not belong in `allowed_hosts`.

**3. Examine the blocked requests.** When the sandbox calls a disallowed host on port 80 or 443, the response is a 403 that names the host. Allow that host only if the agent's work requires it.

**4. Review the web tools separately.** The entries for `web_search` and `web_fetch` in the agent toolset accept `allowed_domains` or `blocked_domains`, which restrict those tools further. Look hardest at agents that run under `unrestricted` networking or in self-hosted environments, where sandboxes run on your own infrastructure. Those setups do not limit the two tools themselves.